**I set `ANTHROPIC_AWS_WORKSPACE_ID` for our AWS deployment. Will the Go client for Anthropic-managed Claude on Google Cloud use that same variable?**

That platform has its own variable: `ANTHROPIC_GOOGLE_CLOUD_WORKSPACE_ID`. In the Anthropic Go SDK, Claude Models on Google Cloud (Anthropic managed) is reached through this package:

```go
import "github.com/anthropics/anthropic-sdk-go/v2/googlecloud"
```

Build a `googlecloud.ClientConfig` value and pass it as `cfg` to `googlecloud.NewClient(ctx, cfg)`. The workspace can be given in two ways: fill in `WorkspaceID` on the config, or export `ANTHROPIC_GOOGLE_CLOUD_WORKSPACE_ID`. Keep in mind that this client is in beta. The `ANTHROPIC_AWS_WORKSPACE_ID` variable belongs to Claude Platform on AWS.